At a small agricultural startup on a Claude Team plan, the soil scientists ask Amara, who holds the Owner role, why they can't start using Claude's research tools on their own.

On Team and Enterprise plans, Claude Science (beta), which adds tools for scientific research to Claude, starts with an Owner. Once it is available for the organization, Amara goes to **Organization settings > Claude Science**, selects **Set up**, and follows the steps. If set-up asks her to turn on **Chat and Cowork unified**, she first checks who gets that setting, because it can be the whole organization.

After set-up, each scientist goes to claude.ai/science and selects **Turn on Claude Science**. They skip that step if an Owner installed it for them. Some Enterprise organizations, and organizations whose data and compliance configuration isn't supported yet, don't have Claude Science available.